A sales director is flying to a trade conference with a list of two hundred attendee names and no idea which of them are existing customers. Reid Robinson, Zapier's Lead Product Manager of AI, handles this with Claude connected through Zapier's MCP integration, where MCP is the Model Context Protocol that lets Claude work with outside tools and data. Anthropic's Claude Enterprise case study calls this strategic intelligence gathering. Before industry events, Robinson asks Claude to research the attendees using Zapier's CRM and web search capabilities. The result is instant context about customers and prospects that he would not otherwise know.